Downloaded skills and the files that tools read and write land in the current directory (`.`) when the `ant` CLI worker for self-hosted Claude Managed Agents (beta) starts with default settings. To put them somewhere else, pass the location with the `--workdir` flag. Make sure that the path is already present on the host at startup, since an existing directory is required.

```bash
# ./agent-files must already exist
ant beta:worker poll --workdir ./agent-files
```